For a long time, Sofia's pull requests from Claude Code carried no credit text. Then she added a custom commit line, and the text appeared in her pull request descriptions again. Her settings now read:

```json
{
  "includeCoAuthoredBy": false,
  "attribution": {
    "commit": "Generated with AI\n\nCo-Authored-By: AI <ai@example.com>"
  }
}
```

The old switch stopped counting. As soon as `attribution.commit` or `attribution.pr` is set, Claude Code ignores the deprecated `includeCoAuthoredBy` setting and uses its default text for whichever of the two was left unset. Sofia set `commit` alone, so `pr` fell back to the default.

Adding an empty `pr` string removes the pull request text again, and the deprecated key can go:

```json
{
  "attribution": {
    "commit": "Generated with AI\n\nCo-Authored-By: AI <ai@example.com>",
    "pr": ""
  }
}
```